**Q: Getting 400s on some plugin lookups and 404s on others when I pass `organization_id` with our parent-wide audit key. What's the difference?**

On Get Plugin (`GET /v1/organizations/plugins/{plugin_id}`) in the Claude Enterprise Plugins API, the two codes point to different problems with that query parameter. A 400 comes back when the value has the wrong form: it is neither an organization UUID nor an ID with the `org_` prefix. A 404 comes back when the organization isn't a child of your key's parent organization, or when the Plugins API isn't available there. The API isn't available to Claude Platform (Claude Console) organizations or to organizations with HIPAA readiness enabled. Fix a 400 by correcting the ID's format, and investigate a 404 by checking the organization's parent and its eligibility.